**Singularity setup for HPC (nextflow-development skill)**

Singularity is what the installation guide of the nextflow-development skill, in Anthropic's bio-research plugin, sets up for HPC (high-performance computing) systems. The guide offers two ways to install it: through apt on Ubuntu or Debian, using the `singularity-container` package, or through conda, using the `singularity` package from the conda-forge channel.

```bash
# Ubuntu/Debian
sudo apt-get install singularity-container

# Or via conda
conda install -c conda-forge singularity
```